Some streams from Claude Haiku 5.5 that a safety classifier stops get a second attempt on another model from the SDK, and others don't. The SDK feature behind that second attempt is client-side fallback, whose coverage of streaming refusals on Claude Haiku 5.5 is partial. To learn which cases qualify, look up your SDK in the client-side fallback reference, where they are listed per SDK. Keep your own handling for `stop_reason` `"refusal"` in the Messages API stream handler for the cases that aren't retried.